# Where the agent runs: Claude Agent SDK versus Claude Managed Agents

The Claude Agent SDK and Claude Managed Agents (beta, header `managed-agents-2026-04-01`) describe work in the same vocabulary of agents, tools and sessions. Location separates them. An Agent SDK application executes inside a process that you operate, while Managed Agents executes in Anthropic's infrastructure. Since the concepts carry over, a migration consists mostly of finding the API-side counterpart of each SDK configuration object.

Configuration comes first. SDK code builds `ClaudeAgentOptions(...)` in Python, or an `options` object in TypeScript, for every run. Managed Agents turns that into one call to `client.beta.agents.create(...)` (Python), which is `POST /v1/agents` over HTTP and `ant beta:agents create` in the CLI. The server stores the resulting agent and tracks its versions.

The run itself maps to a session. Where Python SDK code enters `async with ClaudeSDKClient(...)` or calls `query(...)`, Managed Agents code calls `client.beta.sessions.create(...)` (`POST /v1/sessions`, or `ant beta:sessions create`) and then exchanges events, the typed messages that a client sends to a session and receives from it.

The change of location is most visible in the built-in tools. Under the SDK they act in your process and touch your filesystem. Under Managed Agents, listing `{"type": "agent_toolset_20260401"}` in the agent's tools provides those same tools, but they execute in the session sandbox and operate on `/workspace`.

Local paths therefore need a replacement. The SDK options `cwd` and `add_dirs` (`additionalDirectories` in TypeScript) name directories on your machine. A Managed Agents session gets its files when you upload or mount them as session resources.